**Q: Is this a bug? I'm the Primary Owner, I enabled "Allow members to export their own data," and everyone else sees an "Export data" button except me.**

It's expected behavior. In a Claude organization, Primary Owners don't see the personal "Export data" button, even when that setting is on. Members use that button in Settings > Privacy to export their own chats, while your role has a different route: exporting the whole organization's data.

On a Team or Enterprise plan, open the Claude web app or Claude Desktop, click your initials in the lower left corner, select "Organization settings," open "Data and privacy," and click "Export Data." The download link comes by email.